Diego's company runs Claude Code through a third-party provider. He starts a large refactor, Claude hands part of it to a helper agent, and five minutes later Diego types a new instruction about which folders may be changed. Claude passes a message to the helper. Diego wonders whether the review of the helper's actions knows what he just typed.

The helper is a subagent, and the review is the safety check of auto mode, which Diego has turned on. Claude Code 2.1.359 (January 5, 2027) improved this case on third-party providers: when Claude messages a running subagent, the safety check of that subagent's actions also reads what the user typed since the subagent started.

For Diego, the instruction he typed mid-run is part of what the check reads once Claude messages that subagent. He can confirm his installed version with `claude --version`.